**`mcp-review@anthropic.com` and test access to file transfers**

`mcp-review@anthropic.com` is the address for asking Anthropic to turn on file transfers for testing a Claude connector. Testing takes a Claude account with access to file transfers, which use an experimental MCP extension. If the account lacks access, or the developer isn't sure, the email should give the account's email address. A Team or Enterprise organization also includes its **Organization ID**, found under **Organization settings > Organization and access**. Tests should use made-up files, not real ones.